A magazine editor asks for several things at once on a proof: go to a later page, highlight a phrase and stamp the page DRAFT. He also wants some assurance that the marks landed where intended. In the view-pdf skill of Anthropic's pdf-viewer plugin, the `interact` tool takes a `viewUUID`, the identifier returned when `display_pdf` opened the document, plus one or more commands. The skill tells Claude to batch multiple commands in one call through the `commands` array, where they run sequentially. For the editor, that means `navigate`, `highlight_text` and `add_annotations` can go in a single call, in that order. The skill also says to end batches with `get_screenshot`, which captures a page as an image, so that the changes are verified visually.